Thinking blocks that the current model can't read need no cleanup from your code when a conversation moves to or from Claude Fable 5.2 and back. A thinking block is the part of an assistant turn that holds the model's reasoning. Keep passing the complete conversation on every request. The Claude API drops the unreadable blocks itself, charges nothing for them, and completes the request successfully.